**Build notes: a small admin command-line tool on the Anthropic Go SDK**

The tool has four subcommands, and each maps to one SDK pattern.

`put-file` opens a path with `os.Open()`, checks the error, defers `file.Close()`, and uploads:

```go
fileMetadata, err := client.Files.Upload(context.TODO(), anthropic.FileUploadParams{
	File: anthropic.File(file, "settings.json", "application/json"),
})
if err != nil {
	panic(err)
}
fmt.Println(fileMetadata.ID)
```

Passing `file` unwrapped would also be valid, because upload parameters in multipart requests are typed as `io.Reader`. The SDK would then send whatever follows the last `/` in the path as the name.

`put-text` uploads a string held in memory, using `anthropic.File(strings.NewReader(text), "note.json", "application/json")` as the `File` value, where `text` is the string. The wrapper matters more here. The SDK looks for `Filename()` or `Name()` and for `ContentType()` on the reader, and without them it sends an empty name and `application/octet-stream`. `anthropic.File()` supplies both values.

`all-batches` prints every message batch. It calls `client.Messages.Batches.ListAutoPaging()`, which pulls in further pages by itself, loops on `iter.Next()`, reads `iter.Current()`, and tests `iter.Err()` at the end.

`batch-pages` prints a separator after each page, so it needs to see page boundaries. `.List()` returns one page at a time:

```go
page, err := client.Messages.Batches.List(context.TODO(), anthropic.MessageBatchListParams{
	Limit: anthropic.Int(20),
})
for page != nil {
	for _, batch := range page.Data {
		fmt.Println(batch.ID)
	}
	fmt.Println("---")
	page, err = page.GetNextPage()
}
if err != nil {
	panic(err.Error())
}
```

The final check covers an error from the first `List()` call as well as one from `GetNextPage()`.